**The `sqlite3` completeness check for macOS exports**

The `sqlite3` length query tests whether a macOS export of Claude Office add-in data is whole. Such an export comes from `export-addin-data.sh`, a read-only script in Anthropic's claude-for-msft-365-install plugin that copies chat history, skills, MCP registrations and settings out of Office's browser storage. On macOS those stores are SQLite databases, so the query can be run once against the original file and once against the copy:

```bash
sqlite3 <path>/IndexedDB.sqlite3 'SELECT sum(length(value)) FROM Records;'
```

When the two totals match, the copy is complete.